**I'm new to health data and keep seeing that Carta Healthcare uses Claude for "clinical data abstraction." What is that, in practical terms?**

Clinical data abstraction is the job of finding, inside hospital documentation, the answers that clinical registries need. As Anthropic's case study on Carta Healthcare describes it, the raw material includes physician notes, lab results, medication records and surgical reports, which hospitals generate in large amounts every day. The questions are specific. A registry might ask whether a surgical patient developed an infection within 30 days, what the patient's BMI was at admission, whether antibiotics were administered within the correct window before incision, or what the door-to-balloon time was. Abstraction is the work of extracting each of those answers from the record.